Accuracy rose after a prompt rewrite, so a gym-membership platform shipped it. The platform uses Claude to spot member messages that signal a likely cancellation. Weeks later, the retention staff say they are hearing about fewer at-risk members than before.

The eval had labeled positive cases (likely cancellations) and negative ones, but it collapsed all grades into one number. That is a pitfall when evaluating a Claude app: a variant that "wins" on accuracy may have quietly traded recall, the share of positives caught, for precision, the share of flags that are correct. It may also have shifted the false-positive rate, the share of negatives wrongly flagged. A single number hides both moves.

With `/claude-api build-eval`, such a dataset is graded on separate metrics: precision and recall on the positives, specificity on the negatives, the false-positive rate, and overall accuracy beside them.